Over a year, Lena's standing instructions for Claude Code have grown to several screens. Mixed in with the basic project rules are a long procedure for upgrading dependencies and detailed notes on a reporting format that she touches twice a quarter. All of it comes along even when she is only fixing a typo.

That happens because she wrote everything in CLAUDE.md, the file that Claude Code loads into every conversation. The occasional material fits better in skills, which are instructions that load on demand when Claude matches a request to them. Skills are the better choice for task-specific expertise, for knowledge that is only relevant sometimes, and for detailed procedures that would clutter every conversation.

Lena moves the upgrade procedure and the reporting notes into skills. She keeps in CLAUDE.md only the standards, constraints and style preferences that always apply.